Switching a Python call from `client.messages.create()` to the streaming helper `client.messages.stream()` changes where the request ID lives. Without streaming, the Anthropic Python SDK provides `_request_id` on the top-level returned object, and nested objects raise `AttributeError` for it. A message assembled from a stream raises that error too. Within the streaming `with` block, the ID comes from `stream.request_id`.

```python
from anthropic import Anthropic

client = Anthropic()
messages = [{"role": "user", "content": "Hello, Claude"}]

message = client.messages.create(
    max_tokens=1024, messages=messages, model="claude-opus-5-6"
)
print(message._request_id)  # top-level object

with client.messages.stream(
    max_tokens=1024, messages=messages, model="claude-opus-5-6"
) as stream:
    print(stream.request_id)
```